**Q: I came across "Social Media & Scheduling - Automations.app" on claude.com. What is it?**

Social Media & Scheduling - Automations.app is a plugin listed in the Claude marketplace, under claude.com/marketplace/plugins. Its listing describes it as a way to plan social media content and social media scheduling, and it says the plugin does this with 10 skills. So the plugin covers two related jobs: working out what to post, and working out when those posts go out. The listing also names the work involved, which includes writing posts for a range of social networks and building a social scheduling calendar for them.